**Can the precondition be just the hash string?**

*Quick one: for a safe read-modify-write on a Claude Managed Agents memory, is `precondition=mem.content_sha256` enough?*

It takes an object, not a bare string. The `precondition` parameter of `memories.update` provides optimistic concurrency, meaning you read a memory, modify it, and write it back without clobbering a concurrent writer. Its only supported type is `content_sha256`, and the object carries both a `type` key and a `content_sha256` key. In the Python SDK:

```python
client.beta.memory_stores.memories.update(
    mem.id,
    memory_store_id=store.id,
    content=new_text,
    precondition={"type": "content_sha256", "content_sha256": mem.content_sha256},
)
```

A mismatch returns `409` (`memory_precondition_failed_error`), and the remedy is to re-read and retry. Memory stores are a public beta; the SDK sets the `agent-memory-2026-07-22` header, and adding `managed-agents-2026-04-01` to the same request returns a 400.